In the Claude Console, a developer at a landscaping firm is setting up an agent that should plan crew routes using tools on a firewalled Model Context Protocol (MCP) server. A colleague's notes mention a beta header, and she cannot tell whether it concerns her.

Claude Managed Agents supports MCP tunnels on Claude Platform, which link a workspace to private MCP servers, for all models at research preview status. The required headers (`mcp-client-2026-11-21`, `mcp-client-2026-09-15` or `mcp-client-2025-11-20`) are listed for the Messages API only, not for Managed Agents.

Her setup happens on the Sessions page. She creates a session, selects **Create new agent**, clicks **MCP server** under **MCP servers** and opens the dropdown. Tunnels in the session's workspace with at least one active certificate appear at the top. She picks one and fills in **Subdomain** and **Path**; the **Resolves to** line shows the exact URL.